**Briefing: what successful large-codebase Claude Code deployments share**

*Finding.* In its May 14, 2026 article "How Claude Code works in large codebases", Anthropic reported three patterns that appeared consistently across the deployments it observed. It added that a team's configuration still depends heavily on how its codebase is structured.

*Pattern one: make the codebase navigable at scale.* Anthropic says that Claude Code's usefulness is bounded by its ability to find the right context. Loading too much into every session degrades performance, and loading too little leaves Claude navigating blind. The recommended remedy is lean, layered CLAUDE.md files, the context files that Claude reads automatically and loads additively as it moves through the code. The root file carries pointers and critical gotchas only, and subdirectory files carry local conventions.

*Pattern two: maintain CLAUDE.md as model intelligence evolves.* Instructions written for today's model can become unnecessary or actively constraining when the next one ships. Anthropic's example is a rule splitting every refactor into single-file changes. It may have kept an earlier model on track but would stop a newer one from making coordinated cross-file edits that it handles well.

*Pattern three: assign ownership for management and adoption.* The fastest-spreading rollouts invested in infrastructure before granting broad access. A small team, sometimes one person, wired up the tooling so that Claude fit developer workflows from first use. At one company a couple of engineers had a suite of plugins and MCPs ready on day one. At another, a whole team managing AI coding tools finished the infrastructure before rollout. Developers at both had a productive first experience.

*Known limit.* Anthropic cautioned that even hierarchical CLAUDE.md files break down in edge cases, such as codebases with hundreds of thousands of folders and millions of files, or legacy systems on non-git version control.